Three customers last month needed Aisha to walk them through connecting single sign-on with Okta. She wants written instructions people can follow without her.

The `/kb-article` skill in the customer-support plugin of Anthropic's knowledge-work-plugins repository has a how-to template for step-by-step instructions for accomplishing a task:

```
# How to [accomplish task]

[Overview — what this guide covers and when you'd use it]

## Prerequisites
- [What's needed before starting]

## Steps
### 1. [Action]
[Instruction with specific details]

### 2. [Action]
[Instruction]

## Verify It Worked
[How to confirm success]

## Common Issues
- [Issue]: [Fix]

## Related Articles
- [Links]
```

Aisha's article gets a title naming the task, an overview, what is needed beforehand, numbered steps, a way to confirm success, fixes for common issues and links to related articles. She can start the draft with `/kb-article How to configure SSO with Okta — resolved this for 3 customers last month`.